Five models separate the two Bedrock offerings when it comes to preserved thinking, the feature that settles which earlier reasoning blocks stay usable. Claude Fable 5.2, Claude Mythos 5.2, Claude Mythos 5.1, Claude Opus 5.6, and Claude Sonnet 5.6 are missing from Amazon Bedrock's list, which holds Claude Fable 5.1, Opus 5.5, Sonnet 5.5, and Haiku 5.5. Both lists apply to the Messages API, with no Managed Agents entry on either side. The full set of nine belongs to Amazon Bedrock (bedrock-runtime).